# Worked example: a customer's answer reverses the recommendation

This illustration applies the rules of `customer-inquiry-intake`, a skill in the Claude for Manufacturing plugin that reads requests for quote (RFQs) for make-to-order plants.

**First pass.** Suppose an RFQ names the material as 4130 in one file and 4140 in another, and its drawing has no revision. The skill's outputs record this as follows:

- The ambiguous register lists both material values, each with its source, and explains why the difference matters.
- The missing register lists the revision, why it matters and where it should have come from.
- The open questions are written as plain email text that the estimator can send.
- The bid/no-bid recommendation gives its reasoning and any specific constraint violations. It is marked provisional while questions are open and names the one that would change it: "if the material is 4140 rather than 4130 this becomes a no-bid."
- A payment term that clashes with the plant's standard is flagged, never silently accepted.

**The reply arrives.** The customer confirms 4140 and supplies the revision. The skill treats this reply as new source material, so it re-enters at step 2 (extraction) and is extracted like anything else, with its own source reference. The gaps register shrinks, and step 6 re-scores the recommendation on the fuller picture. No second inquiry is created. The reply is a revision of the existing one, handled by the mechanism that a revised RFQ uses.

**Reporting the change.** The recommendation has moved from bid to no-bid. The skill instructs Claude to say plainly that it changed and to give the cause, which here is the confirmed material. Its stated reason is that "a recommendation that silently reverses between two readings is worse than either version of it."

Had no reply come within the configured interval, the output would have included a staleness notice.